A hotel booking assistant is forty turns into a chat when the guest turns out to be a loyalty member. The room-search tool now needs a new description and an extra input, but the developer doesn't want to touch the tool list at the front of the prompt, because that would restart the prompt cache.

Mid-conversation tool changes (beta) on the Claude API cover this. With the beta header `inline-tools-2026-09-15` and a supported model such as Claude Opus 5.6, append a system message to `messages[]` holding a `tool_addition` block that carries the full definition. In Python:

```python
{"role": "system", "content": [
    {"type": "tool_addition", "tool": {"type": "tool_definition", "definition": {...}}},
]}
```

The new definition replaces the earlier one of the same name from that point in the conversation onward. The `tools[]` array keeps being sent exactly as it was first sent.